**Q: I'd like to tidy up the text of a compaction block before sending it back to the Claude Messages API. Would the API even notice?**

It would. The Claude Messages API checks a `compaction` block against what it returned, and three HTTP 400 errors cover different fields of the block:

- `compaction_content_mismatch`: the block's `content` differs from the text its `signature` recorded.
- `compaction_signature_invalid`: the block's `signature` does not verify.
- `compaction_tool_changes_mismatch`: the block's `tool_changes` differs from what was returned with the block.

Editing the text falls under the first error, since the `content` would no longer match what the `signature` recorded. Each of these names arrives as the `error_code` value.